`thinking: {"type": "enabled", "budget_tokens": N}` turns on thinking with a token budget on Claude Haiku 4.5. Claude Haiku 5.5 answers the same value with a 400 error. A Messages API request being migrated switches to adaptive thinking, and `output_config.effort` then sets how much the model thinks:

```json
{
  "model": "claude-haiku-5-5",
  "max_tokens": 16000,
  "thinking": { "type": "adaptive" },
  "output_config": { "effort": "medium" },
  "messages": [{ "role": "user", "content": "..." }]
}
```